`allowedMcpServers`, Claude Code's allowlist for MCP servers, has three states. Unset, which is the default, it blocks no servers. Set to an empty array, it allows no servers:

```json
{ "allowedMcpServers": [] }
```

Populated with entries, it allows only the servers that match. For both the empty and the populated list, servers that skip the allowlist check, such as those provided through `managedMcpServers`, still load.